A manufacturer that wants Claude to work with information from its shop-floor equipment needs a link between the assistant and that equipment. The Claude marketplace lists a connector built for this purpose, covering industrial machines, IoT devices, edge applications and operational data. It is called IronFlock, and its stated aim is to carry real-world manufacturing insights into a user's AI workflows.